**Architecture decision record: wake our self-hosted worker by webhook**

*Context.* We run Claude Managed Agents (beta, header `managed-agents-2026-04-01`) with self-hosted sandboxes. A worker can claim work in two ways. An always-on process polls continuously over outbound HTTPS. A webhook-triggered handler avoids the idle poller but needs an endpoint that Anthropic can reach.

*Decision.* We use webhook triggering with an SDK worker, since the `ant` CLI doesn't support it. In the Claude Console's webhook settings we define an endpoint that listens for `session.status_run_started`. When the event fires, our handler starts the worker, drains the environment's work queue, and gives each claimed item to `handle_item()`. The equivalents are `handleItem()` in TypeScript and `HandleItem()` in Go.

*Required on the host before the handler starts.*

- The environment ID and the environment key.
- The webhook signing key, for verifying payloads:

```bash
export ANTHROPIC_WEBHOOK_SIGNING_KEY="whsec_..."
```

- A working directory that already exists and that the handler's user can write to. Anthropic's samples use `/workspace`.

*Consequences.* We base the handler on Anthropic's sample, so all claimed items execute in a single process, and items from different deliveries overlap in time. Their sessions share one filesystem, with `/workspace` and `/mnt/memory` common to all of them.

*Revisit when.* Two sessions attach the same memory store, or we need a fresh filesystem, resource limits or per-session network controls. Running one sandbox per session is the pattern for that stronger isolation.